Containers on ECS generate subtitles summaries for a film-festival catalog, and the developer was about to bake a long-lived secret into the image so they could reach Claude.

SigV4 authentication on Claude Platform on AWS signs requests with AWS credentials, configured through a method the SDK supports. The AWS default credential provider chain includes:

* Environment variables (`AWS_ACCESS_KEY_ID`, `AWS_SECRET_ACCESS_KEY`, `AWS_SESSION_TOKEN`)
* The shared credentials file, `~/.aws/credentials`
* The shared config file, `~/.aws/config`, including SSO and `credential_process`
* Web identity (`AWS_WEB_IDENTITY_TOKEN_FILE` and `AWS_ROLE_ARN`) for IRSA and GitHub Actions
* ECS container credentials
* The EC2 instance metadata service (IMDS)

ECS container credentials fit the festival's workload, and the developer's workstation can rely on SSO in `~/.aws/config`. To confirm that the credentials work, run:

```bash
aws sts get-caller-identity
```